For a monthly review, an operations analyst downloads thirty daily Claude project reports and adds up every column in a spreadsheet. Her user totals are inflated, because a person active on ten days is counted ten times.

Get Project Usage, the beta Claude API endpoint `GET /v1/organizations/analytics/projects` (Claude Enterprise plan, `read:analytics` key scope, new projects experience), has a rollup mode for this. Sending `starting_date` instead of `date` returns one row per entity, aggregated over the whole range. The value is an inclusive UTC date in YYYY-MM-DD format, no earlier than 2026-01-01, such as `starting_date=2026-05-01`.

Addable counters are summed across days. A distinct count is never summed where that could double-count. Depending on the field, it is recomputed exactly over the window, approximate with typical error under 2%, null, or, for creation-event counts, an exact per-day sum. Each field's description says which.